**Is there a simple rule for when my code owes Claude a `tool_result`?**

Yes. If your application ran the operation, your application reports the output. A `tool_result` block is how you send a tool's output back through the Claude API, and it applies to client-executed tools only. Those are the user-defined tools that you wrote, plus the five tools whose schema Anthropic publishes but whose execution is yours: `memory`, `bash`, `text_editor`, `computer` and `browser`.

The server tools are different. Anthropic runs the code for `web_search`, `web_fetch`, `code_execution` and `tool_search`, and you never construct a `tool_result` block for any of those four.